**How to write preflight checks for Claude Opus 5 requests in Python**

Two small helpers catch configuration mistakes before a request is built. They use plain Python, call no SDK, and the platform keys are labels of your own choosing.

```python
OPUS_5_IDS = {
    "claude_api": "claude-opus-5",
    "bedrock": "anthropic.claude-opus-5",
    "bedrock_runtime": "global.anthropic.claude-opus-5",
    "gcp_google_managed": "claude-opus-5",
    "gcp_anthropic_managed": "claude-opus-5",
    "foundry": "claude-opus-5",
    "claude_platform_aws": "claude-opus-5",
}

def needs_long_output_beta(batch: bool, betas: set[str]) -> bool:
    return batch and "output-300k-2026-03-24" in betas

def opus_5_output_limit(batch: bool, betas: set[str]) -> str:
    return "300K" if needs_long_output_beta(batch, betas) else "128K"
```

**1. Resolve the model ID.** The dictionary has one entry for each of the seven platforms offering Claude Opus 5: the Claude API, Amazon Bedrock, Amazon Bedrock (bedrock-runtime), Claude Models on Google Cloud in its Google managed and Anthropic managed forms, Microsoft Foundry, and Claude Platform on AWS. Only the Bedrock entries carry a prefix. Claude Platform on AWS uses the bare `claude-opus-5`.

**2. Resolve the output ceiling.** Synchronous Messages API calls to Claude Opus 5 can produce up to 128K tokens. The 300K figure is a beta capability with two conditions, which the helper joins with `and`: the request goes through the Message Batches API, and it sends the `output-300k-2026-03-24` header.

**3. Check before reusing the helper.** The 300k batch option also applies to Claude Haiku 5.5, to Claude Sonnet 4.6, Sonnet 5 and Sonnet 5.5, and to Claude Opus 4.6, Opus 4.7, Opus 4.8 and Opus 5.5. For a model outside that group, do not assume the helper's larger answer.